**A smoke test that only creates a session misses bad MCP credentials**

Consider a deployment check that creates a Claude Managed Agents session with `vault_ids` set and passes if the call succeeds. Such a check passes even when the vault holds an invalid credential for one of the agent's declared MCP (Model Context Protocol) servers, because bad vault credentials don't block creation. To detect the problem, the check has to look at the session's events, where the auth failure appears as a `session.error` event.